**Building an alphabetical directory of user profiles**

A developer at a coaching platform displays the user profiles that his company keeps with the Claude API. His PHP admin page downloads the whole list and sorts it in memory so that staff can find people by name.

The Anthropic PHP SDK can request that order directly. Version 0.45.0 (2026-08-31) added sorting of the user profile list by name with `order_by=name`, which replaces his local sort.

Two later releases added more to user profiles:

- 0.48.0 (2026-09-10) added the `user-profiles-2026-09-04` beta value and `external_user_details`.
- 0.49.0 (2026-09-15) added a `workspace_id` parameter to the user profiles methods.

Sorting alone needs 0.45.0. If the page should also show `external_user_details` and pass a `workspace_id`, 0.49.0 is the first release with all three. Version 0.60.0 (2026-10-20) later made User Profiles generally available.